Wanting a quieter laptop, Andre switched off background reporting in Claude Code. Afterward he found he could no longer pick up his session from another device.

Claude Code sends two kinds of operational telemetry, and each has its own switch:

- `DISABLE_TELEMETRY=1` stops usage metrics.
- `DISABLE_ERROR_REPORTING=1` stops error reports.

Setting `CLAUDE_CODE_DISABLE_NONESSENTIAL_TRAFFIC` turns off all non-essential traffic at once.

Andre's symptom matches a side effect. Both `DISABLE_TELEMETRY` and `CLAUDE_CODE_DISABLE_NONESSENTIAL_TRAFFIC` also disable feature-flag evaluation, and that can make Remote Control, the feature that syncs a local session's conversation across devices, unavailable. `DISABLE_ERROR_REPORTING` has no such effect.

If he relies on Remote Control, he can unset those two variables and keep only the error report opt-out:

```bash
export DISABLE_ERROR_REPORTING=1
```